# Glossary: response terms in programmatic tool calling

Programmatic tool calling lets Claude call your tools from code running in a code execution container. It is stable on the Claude API, Claude Platform on AWS, Claude Models on Google Cloud (Anthropic managed) and Microsoft Foundry (hosted on Anthropic), and it requires code execution tool version `code_execution_20260120` or later.

**`server_tool_use`.** The block that holds the code Claude runs. Its `id` looks like `srvtoolu_abc123`.

**`caller`.** A field on each `tool_use` block that says who made the call: `{"type": "direct"}`, or a code execution version such as `code_execution_20260120`.

**Pause.** A response whose `stop_reason` is `"tool_use"` and which contains a `tool_use` block with a code execution `caller`. The code is waiting for your client. Read both signals, `stop_reason` and every block's `caller`, to tell a pause from a finished code execution.

**`tool_result`.** Your answer to a paused call. Its `tool_use_id` is the `id` of the `tool_use` block, and never the `srvtoolu_...` value:

```json
{"type": "tool_result", "tool_use_id": "toolu_def456",
 "content": "[{\"customer_id\": \"C1\", \"revenue\": 45000}, {\"customer_id\": \"C2\", \"revenue\": 38000}, ...]"}
```

**`code_execution_tool_result`.** The API's report of a completed run. Here `tool_use_id` does point to the `server_tool_use` block, and `stdout` contains the script's printed output:

```json
{
  "type": "code_execution_tool_result",
  "tool_use_id": "srvtoolu_abc123",
  "content": {
    "type": "code_execution_result",
    "stdout": "Top 5 customers: [...]",
    "stderr": "",
    "return_code": 0,
    "content": []
  }
}
```

**Final response.** The response that closes the workflow after the code finishes. It has `stop_reason: "end_turn"`. Its `content` lists the `code_execution_tool_result` block first, followed by a `text` block with Claude's reply to the user.